**Design system import in Claude Design**

Design system import is the Claude Design feature that brings a user's existing components into the product. Anthropic rebuilt it to give more flexibility and increase precision. It accepts one design system or several, and they can come from a GitHub repo, design files, or raw uploads. Once a system is imported, Claude builds with its components, checks the output against the design system, and makes corrections before the user sees the result.